A repetition of an eval example that ends in any state other than `'ok'`, such as `'truncated'`, carries no metric values in a hillclimb `state.json` (claude-api skill, schema v2). Its `scores` field is still written, but as `{}`. The state itself is stored in a string field that ok repetitions leave out entirely:

```json
[ { "scores": { "accuracy": 1 } }, { "status": "truncated", "scores": {} } ]
```

The first entry is ok and the second is not. The field marking the difference is `status` on `RepResult`.